The CMS Coverage connector, which lets Claude search Medicare Part B coverage policies, is set up by an organization Owner on a Claude Team or Enterprise plan in four steps:

1. Navigate to Admin settings > Connectors.
2. Click "Browse connectors".
3. Click "CMS Coverage".
4. Click "Add to your team".

This path applies to Owners; individual Claude users connect from Settings > Connectors instead.